**How an inbound message is routed to Claude or to Claude Code**

Once a sender passes the allowlist, the example channel server `webhook.ts` sends the message body to one of two destinations. Ordinary text is forwarded to Claude as a channel event through `notifications/claude/channel`. An answer to a permission prompt skips Claude entirely and reaches Claude Code as a verdict through `notifications/claude/channel/permission`. The server recognizes such an answer by its form, `yes <id>` or `no <id>`, where the ID is the five-letter code shown in the prompt. Claude Code channels (MCP servers that push events into a session) are a research preview, and Team and Enterprise organizations have to enable them.

```bash
# forwarded to Claude as a channel event
curl -d "list the files in this directory" -H "X-Sender: dev" localhost:8788

# sent to Claude Code as a verdict
curl -d "yes <id>" -H "X-Sender: dev" localhost:8788
```